**On call tonight and traces from Claude stopped arriving. Fastest way to see whether the export is erroring or switched off?**

Open the OpenTelemetry settings page in the Claude Console and read the **Delivery** column for your destination, the endpoint that receives Claude API spans. The state can be up to a minute late.

- **Failing** means the last delivery failed. Hover over it to read the last error, then match it to a likely cause. For example, status 401 or 403 points to a wrong authentication header.
- **Disabled** means the destination doesn't receive spans. Hovering over it shows why. The API disables a destination when the endpoint sends a `3xx` redirect or when all deliveries fail for 24 hours.